**Briefing: credit and summary tools in OnePay for Claude**

**What it is.** OnePay has an entry in the Claude marketplace (claude.com/marketplace/plugins/onepay). Connecting it links Claude to the user's OnePay accounts. The listing says the result is that users can get answers about those accounts from Claude and gain a better understanding of their finances. The integration exposes its functions to Claude as named tools.

**Credit score tools.** Three tools share the `get_credit_score` stem:

- `get_credit_score`
- `get_credit_score_factors`
- `get_credit_score_history`

Their names separate the score itself from its factors and from its history. The descriptive paragraph of the listing does not mention credit scores, so the tool list is where this subject appears.

**Summary tools.** Five tools end in `_summary`:

- `get_credit_card_summary`
- `get_pay_later_summary`
- `get_invest_summary`
- `get_crypto_summary`
- `get_rewards_summary`

The first four carry the names of OnePay account types: Credit Card, Pay Later, Invest and Crypto. The last one is named for rewards.

**A naming point.** The word "credit" appears in both groups. Tools that begin with `get_credit_card_` are named for the Credit Card account, and `get_credit_card_summary` is the summary tool among them. Tools that begin with `get_credit_score` are named for the score and form a separate set of three.

**What the listing leaves unstated.** The tools are listed by name only. Parameters and return values are not given on the marketplace page, so the names are the only published guide there to what each tool covers.